`drawImage` is the Zoom Apps SDK Layers API method for adding images such as backgrounds, overlays and borders. It expects a standard JavaScript `ImageData` object and not base64. The Zoom plugin's guide obtains one by drawing on a canvas and calling `ctx.getImageData()`. The call returns an `imageId`, which should be saved for a later `clearImage()`.

```javascript
const canvas = document.createElement('canvas');
canvas.width = 1280;
canvas.height = 720;
const ctx = canvas.getContext('2d');
// ... draw on canvas ...
const imageData = ctx.getImageData(0, 0, canvas.width, canvas.height);

const { imageId } = await zoomSdk.drawImage({
  imageData,
  x: 0, y: 0,
  zIndex: 0
});
```